**Four misconceptions about combining server and client tools on the Claude API**

*"Any tool that Anthropic defines also runs on Anthropic's side."* Execution decides the category, and authorship does not. The Bash tool has an Anthropic schema, yet your code runs it, so it is a client tool and produces `tool_use` blocks just as a user-defined tool does. Server tools such as `web_search` and `web_fetch` run inside the API. For those you read the `server_tool_use` call (`id`, `name`, `input`) and its result, and you send no `tool_result`.

*"In parallel calls, the server tool finishes while I wait."* When one group of parallel tool calls contains a server tool such as `web_fetch` and a client tool such as a user-defined `run_command`, the API does not run the server tool yet. It returns immediately so that the client tool goes first. The deferred call executes once your next request delivers the client `tool_result` blocks.

*"An unrun server tool always means `pause_turn`."* That stop reason signals that the API paused its server-side agentic loop during a long-running turn, and you continue by passing the paused response back unchanged. A mixed turn stops with `stop_reason: "tool_use"`, and you continue it by answering the client tools with `tool_result` blocks.

*"A status field will tell me which server call is pending."* No such marker exists. Compare each `server_tool_use` block's `id` with the result blocks in the same response. An `id` without a match is still waiting. A call whose result block is already present is complete and needs nothing from you.